**Writing a filter over `anthropic_beta_rbac_roles` output in the Anthropic Terraform provider. Anything that isn't built-in is custom, so one check is enough?**

That assumption is not safe. Each item's `source` attribute says whether the RBAC Role is built-in or custom, and it does so through two nested attributes, `built_in` and `custom`. The provider's documentation warns that more values of `type` may be added, "so do not treat every role that is not `built_in` as `custom`." If your filter is meant to find custom roles, check for `custom` directly instead of inferring it from the absence of `built_in`. Otherwise a role of a type added later would be mislabeled as custom.